**Can Claude turn my Word doc into slides? And would going from raw data to a memo and a deck mean separate jobs?**

With code execution and file creation, Claude converts documents from one format to another while preserving or enhancing the content. Prompts can be short:

```
Convert this Word document to a presentation.
```

```
Explain this Excel spreadsheet in a Word report with commentary.
```

Claude also supports workflows that need several format conversions. For example, you could upload a CSV file and ask it to create a financial model, write a memo summarizing that model, and generate a PowerPoint to share the results.